**We already have a Claude Platform organization. Can Anthropic bill us for the Claude usage that happens inside Major?**

It can, on one condition. Major, the enterprise app-building platform powered by Claude, supports linked billing, a feature that is in beta. The condition is that Anthropic bills your Claude Platform organization directly. If it does, you can link that organization in Major, and Anthropic then bills you for the Claude usage that takes place in Major. Linked billing covers that Claude usage only, since any subscription Major charges is billed separately.